A concrete, specific description of the task, an expected impact rated high, medium or low, an estimate of effort, and any dependencies accompany every recommended action at the end of a search engine optimization audit. Claude includes these four details for each item in the prioritized action plan because the `/seo-audit` skill, from the marketing plugin in Anthropic's anthropics/knowledge-work-plugins repository on GitHub, calls for them.